# Fixing an agent whose workflows setting survived a cleanup

**Applies to:** `anthropic_beta_agent` (beta) in the Anthropic Terraform provider, with the `multiagent_20261001` type.

**Symptom.** You cut the `workflows` lines out of the configuration and applied, yet the agent's workflows setting is what it was before. The configuration now reads:

```hcl
multiagent = {
  multiagent_20261001 = {
    subagents = { enabled = { predefined_agents = [{ self = {} }] } }
  }
}
```

**Cause.** Omission doesn't switch anything off. When `subagents`, `workflows` or `advisor` disappears from the Terraform configuration, the agent keeps the value that it already has.

**Fix.** Put the setting back with `disabled = {}` inside it:

```hcl
multiagent = {
  multiagent_20261001 = {
    subagents = { enabled = { predefined_agents = [{ self = {} }] } }
    workflows = { disabled = {} }
  }
}
```

**Placement check.** The `multiagent` object has one key, the dated type name `multiagent_20261001`, and all three settings sit within it. This type is what lets an agent delegate to subagents, start workflow runs and consult an advisor model.

**Don't confuse the two lists.** The `predefined_agents` list under `subagents.enabled` names delegation targets, and here `{ self = {} }` lets the agent delegate to copies of itself. The list of the same name under `workflows.enabled` names the agents available to a workflow.

**If a session still shows the old settings.** The fix changes the agent, so the apply publishes a new version and raises `version`, a counter that begins at 1. A session given just the agent's ID uses the latest version, while one that also names an earlier version remains on it.